Every Monday, a platform engineer at an online bookstore downloads the company's Claude API keys and deletes rows by hand until only the live ones remain. The chore grows longer each month.

The Claude API can do that sorting in the request. Its List API Keys endpoint, `GET /v1/organizations/api_keys`, accepts an optional query parameter named `status` that filters by API key status. It takes one of four values: `"active"`, `"archived"`, `"expired"` or `"inactive"`.

For the Monday report, she requests the active keys:

```bash
curl "https://api.anthropic.com/v1/organizations/api_keys?status=active" \
    -H 'anthropic-version: 2026-10-21' \
    -H "Authorization: Bearer $ANTHROPIC_API_KEY"
```

Changing the value to `expired` gives her the expired keys for a separate review. Results are paginated, 20 per page by default, and Admin API keys appear only when she asks for them.